The browser's `Origin` header survives when a back end passes a request on to the Claude API as it is. The API then treats the call as coming from a browser, so the `anthropic-dangerous-direct-browser-access: true` header requirement applies, along with any organization or workspace setting that blocks browser requests. To avoid this, have the back end create a new request to the Claude API.